**Q: Where do links go in a prep doc built by the Claude for Financial Advisors pre-meeting skill?**

Each link that a read returned under `sources:` goes whole beside that system's name in the "Sources and as-of" line of the Data Note, the doc's provenance section, whatever the read's status. That line is the one place for the link: it is never repeated on a line citing the system, and links are never set out as a list of their own. Entries from the research platform are the exception, since their links stay where the research read put them. An article's title remains linked to its `source_url`, and a chart's "View the chart" link remains beside the point it supports.